Anthropic's AI for Science Program provides free API credits for standard Claude models only. It does not extend access to non-standard, non-public or experimental models, a limit Anthropic keeps in order to sustain a free, high-volume program. Non-standard or nonpublic model access is reserved for a very limited number of pre-deployment testing partnerships, and those partnerships are not part of the program. Anthropic says it may consider expanding access to additional models in the future.